Priya runs developer infrastructure at a game studio. Her engineers run an in-house tool to spin up a build machine, copy the hostname from the terminal, and type it into Claude Desktop so that Claude Code can work there over SSH. She wants one click instead.

Claude Desktop's `sshHostCommands` settings key does this. She sets an entry's `command` to the program and arguments that create the machine and print its host:

```json
{
  "sshHostCommands": [
    { "id": "devbox", "name": "Dev box", "command": "acme-dev create" }
  ]
}
```

Here `acme-dev create` stands for her tool. Engineers see **Create Dev box** in the environment selector. Selecting it runs the command on their computer, saves an SSH connection to the printed host, and connects. The item needs local sessions on and a supported Desktop version and account. Desktop never stops or deletes these machines, so they can keep costing money.